**Keeping Google credentials from working outside Claude**

One way a usable Google credential could escape Claude is through a workload. If Claude can start its own code as a service account, say on a virtual machine, that code might acquire a credential that remains valid beyond Claude. For this reason, an admin setting up a Google Cloud identity connection for Claude Tag withholds every permission that allows such execution. It makes no difference whether Claude acts as the federated identity itself or as a dedicated service account; neither one should hold a permission of that kind.